An attorney whose whole job is board meetings and written consents is about to set up a legal assistant. He has never kept a diligence request list and expects to be asked for one anyway.

He should not be. The corporate-legal plugin in Anthropic's claude-for-legal repository is split into four modules, one per practice area: M&A, Board & Secretary, Public Company and Entity Management. Its cold-start-interview skill tells Claude not to assume that all modules are active. Claude is to ask first and interview only for what is live. The skill's example is that a deal-only attorney doesn't need public company governance setup.

The same rule covers seed documents, the example files requested during setup. The request list and issues memo are to be asked for only if M&A is active, since a board-only attorney doesn't need to provide diligence documents.